**One change improved my Claude agent's median a lot but barely touched the slow tasks, and another did the reverse. Which should I ship?**

Choose according to what your users feel more; that is the Claude Cookbook's advice for latency work. The two measures are p50, the median time that half of tasks finish within, and p90, the time that 90% of tasks finish within.

For a person on a call, such as with a voice agent, the long silences stand out, so the change that lowers p90 deserves priority. For someone waiting on a finished result, the typical wait is what registers, so favor the p50 improvement. Stalls that are rarer still call for a separate fix: put a limit on how long the longest task can run.